On a Docker Compose install of a Claude Enterprise MCP tunnel, the daily renewal runs the configured proxy image too, so only a verified or self-built digest belongs in the configuration. While preparing an upgrade, leave alone any image that was rebuilt and pinned for the new release earlier in the process, and give the others their new digests. Those edits go in the `.env` file, under `TUNNEL_CLIENT_IMAGE` and `PROXY_IMAGE`.